`SUBAGENTS` is the list in a breakout's `config.py` that enables sub-agents from the shared library in Anthropic's Agent SDK workshop (anthropics/agent-sdk-workshop, Python). It works in any breakout. Add the sub-agent's name to the list:

```python
SUBAGENTS = ["researcher", "translator"]
```

After you re-run, the main agent has "translator" as an option when it calls the `Task` tool.